Tomás runs a small platform team at an online retailer. He has been dictating his morning updates to Claude by hand and asks what he would gain by linking the team's systems.

In Anthropic's Engineering plugin (knowledge-work-plugins repository), the `/standup` skill works without connections but becomes "supercharged", in the skill's own word, when tools are connected. Each of four kinds of tool adds something specific:

- Source control adds recent commits and PRs (pull requests).
- A project tracker adds ticket status changes.
- Chat adds relevant discussions and decisions.
- CI/CD, the build and deployment pipeline, adds build and deploy status.

The plugin's README says these connections are MCP connectors. Since Tomás spends much of his day on releases, the CI/CD link is the one that would bring build and deploy status into his update.